**Q: Which Sonnet models sit at $3 in and $15 out, and can I still use them?**

Three do: Claude Sonnet 4.6, Claude Sonnet 4.5 and Claude Sonnet 4. Each is listed at $3 / MTok (million tokens) for base input and $15 / MTok for output. Their prompt caching rates also match, at $3.75 / MTok for a write to the 5-minute cache, $6 / MTok for a write to the 1-hour cache, and $0.30 / MTok for cache hits and refreshes.

Availability varies. Claude Sonnet 4.5 is retired, except on Amazon Bedrock (`bedrock-runtime`). Claude Sonnet 4 is retired, except on Claude Models on Google Cloud (Google managed). Claude Sonnet 4.6 is the one of the three that is not marked retired.